**Q: Year-to-date numbers for Meeting SDK rather than Video SDK. Which function?**

Use `getMeetingSDKYTDUsage()` from the minutes-calculation guide in the partner-built Zoom plugin (anthropics/knowledge-work-plugins). It works through Zoom's Reports API, calling `getDailyUsageSummary(year, month)` for each month from January to the current one and fetching them in parallel.

```javascript
for (let month = 1; month <= currentMonth; month++) {
  monthPromises.push(getDailyUsageSummary(year, month));
}
const monthlyResults = await Promise.all(monthPromises);
```

The monthly results are aggregated into `ytdTotals`, which holds `totalMeetings`, `totalMinutes` and `totalParticipants`. The function also returns a `monthlyBreakdown` of meetings, minutes and participants per period, and `averageMonthly`, which divides each total by the current month number and rounds it.